"You must validate settings before use" is the kind of sentence a Claude Code plugin skill should not contain, because it addresses the reader in the second person. The accepted wording is "Validate settings before use", and likewise "To create a hook, define the event type" replaces "You should create a hook by defining the event type". Anthropic's plugin-dev skill-development skill requires this verb-first style and calls it imperative/infinitive form.